# How the judge grades answers in the Claude Cookbook's RAG guide

Retrieval augmented generation (RAG) lets Claude answer domain-specific questions from a knowledge base such as internal documents. The Claude Cookbook's RAG guide, published July 2, 2024, measures the final answers of such a system with an end-to-end evaluation in which a Claude model acts as judge. For each question, the judge compares the generated answer with a reference "correct answer" and replies in XML. A `<content>` element holds an `<explanation>` of the reasoning and an `<is_correct>` value of `true` or `false`.

In the recorded run, Claude 3 Haiku generated the answers and Claude 3.5 Sonnet judged them. The judge accepted an answer that preserved the substance of the reference, even when the wording differed or extra detail appeared. It rejected an answer that contradicted the reference or missed a critical point.

One question about Claude for Sheets shows the lenient side of this rule. The reference said that users can get started quickly by making a copy of a provided Claude for Sheets template workbook. The generated answer broke this into more detailed steps and still passed (explanation shortened here):

```xml
<content>
<explanation>The Generated Answer is correct as it conveys the same core information as the Correct Answer - that users can get started quickly by making a copy of a provided Claude for Sheets template workbook. ...</explanation>
<is_correct>true</is_correct>
</content>
```

The test set had 100 questions, and that run advanced at roughly 5 to 6.5 seconds per question. After 30 questions the running accuracy stood at 0.6000. Those figures belong to Claude 3 Haiku and Claude 3.5 Sonnet, and absolute values will differ on current models.